**Code review: a Python handler for Managed Agents vault webhooks**

The handler under review uses the Anthropic Python SDK. `event` is the value returned by `client.beta.webhooks.unwrap()`, and the helper functions belong to the application.

```python
data = event.data
match data.type:
    case "vault_credential.refresh_failed":
        alert_oncall(data.vault_credential_id)
    case "vault_credential.deleted":
        alert_oncall(data.vault_credential_id)
    case "session.deleted":
        session = client.beta.sessions.retrieve(data.session_id)
        notify_user(session)
```

**First case: keep it.** In Claude Managed Agents, `vault_credential.refresh_failed` reports that an MCP OAuth credential stored in a vault could not be refreshed. Alerting on-call is a reasonable response.

**Second case: too noisy.** A credential can be deleted directly or through its vault. Deleting a vault fires `vault.deleted` plus one `vault_credential.deleted` for each credential inside, so removing a vault with ten credentials pages on-call ten times. Archival works similarly: `vault_credential.archived` fires for a direct archive and for archival of the vault, which `vault.archived` reports. The remaining types in the family are `vault.created` and `vault_credential.created`.

**Third case: a bug.** After `session.deleted` there is no session to retrieve. The event itself is final. The same holds for `vault.deleted`, `vault_credential.deleted`, `agent.deleted`, `deployment.deleted`, `environment.deleted` and `memory_store.deleted`.

Suggested revision, where `forget` removes the application's own record:

```python
data = event.data
match data.type:
    case "vault_credential.refresh_failed":
        alert_oncall(data.vault_credential_id)
    case "vault_credential.deleted":
        forget(data.vault_credential_id)
    case "session.deleted":
        forget(data.session_id)
```